`GET /v1/environments/{id}/work` returns the list of pending work for a self-hosted sandbox in Claude Managed Agents. The endpoint reached Claude Platform on AWS on June 10, 2026. On that platform, calls to it are authorized through IAM, and the action that grants access is `GetEnvironment`.

```
GET /v1/environments/{id}/work
```